**A queue that sometimes delivers twice**

The job queue at a grocery-delivery company occasionally hands the same task to two workers. One task type sends Anthropic the team's finding on flagged messages, and the developer is about to build a lock table to stop duplicates.

Identical duplicates are harmless. The task responds to a Safety Case, Anthropic's notice listing flagged messages, through the Safety Cases API (beta, part of the Compliance API). After the first response closes the case:

| Next request | Result |
| --- | --- |
| The same response | 200, and nothing changes |
| Any other valid response | 400, with `error.details.error_code` set to `case_closed` |

If the payload is fixed when the task is queued, a repeated delivery is a safe retry. A `case_closed` error means something else: the case is already closed, and this request differs from the response that would count as a repeat.